**When I mark a tool result for caching, is Claude's answer cached too?**

*In my Claude API tool loop with thinking, I put the cache marker on the final `tool_result`. What exactly ends up stored?*

The request's content is cached, and its response is not. Consider this exchange, in shorthand where `cache=True` stands for the cache marker:

```text
User: ["What's the weather in Paris?"],
Assistant: [thinking_block_1] + [tool_use block 1],
User: [tool_result_1, cache=True]
Response: [thinking_block_2] + [text block 2]
```

The prompt cache here includes four items: the user message, `thinking_block_1` (Claude's earlier reasoning), `tool_use block 1` (its tool call) and `tool_result_1` (the output you returned). This request does not cache `thinking_block_2` or `text block 2`, because Claude generated them as its reply.